**`runCreateWorker(queue, deps, concurrency = 8)`**

`runCreateWorker` is the high-volume create worker in the Zoom plugin's distributed meeting fallback reference. It receives batches of `concurrency` jobs and runs them in parallel. An open circuit breaker requeues a job for 30,000 ms. Otherwise the worker takes a rate-limiter token, creates the meeting, records success and acks; a failure is recorded and the job retried later with one more attempt counted.

```ts
if (!deps.breaker.canCall()) {
  await queue.retryLater(job, 30_000);
  return;
}

try {
  await deps.limiter.take();
  await deps.createMeeting(job);
  deps.breaker.recordSuccess();
  await queue.ack(job);
} catch (e: any) {
  deps.breaker.recordFailure();
  const delay = backoff(job.attempts, 500, 60_000);
  await queue.retryLater({ ...job, attempts: job.attempts + 1 }, delay);
}
```